**Q: The REST path for a session resource has two IDs in it, so I assumed the Go methods go `Get(ctx, sessionID, resourceID, ...)`. My compiler disagrees. What's the real signature?**

Only one ID is positional. In the Anthropic Go SDK (anthropic-sdk-go), the beta methods `Get`, `Update` and `Delete` on `client.Beta.Sessions.Resources` each take a context, `resourceID`, and a params struct. All three target `/v1/sessions/{session_id}/resources/{resource_id}`, using GET, POST and DELETE in that order.

```go
// GET
client.Beta.Sessions.Resources.Get(ctx context.Context, resourceID string, params anthropic.BetaSessionResourceGetParams) (*anthropic.BetaSessionResourceGetResponseUnion, error)
// POST
client.Beta.Sessions.Resources.Update(ctx context.Context, resourceID string, params anthropic.BetaSessionResourceUpdateParams) (*anthropic.BetaSessionResourceUpdateResponseUnion, error)
// DELETE
client.Beta.Sessions.Resources.Delete(ctx context.Context, resourceID string, params anthropic.BetaSessionResourceDeleteParams) (*anthropic.BetaManagedAgentsDeleteSessionResource, error)
```

Each method has its own return type, so a variable declared for the result of `Get` cannot hold the result of `Update` or `Delete`.